# Troubleshooting: HTTP 403 when disabling a Claude API key

**Symptom.** A call to `POST /v1/organizations/api_keys/{api_key_id}/disable` returns HTTP status 403. On success, this Claude API endpoint would have turned the key off until it is enabled again, set its `status` to `inactive`, and caused requests with that key to be refused.

**Diagnosis.** Look in the response body at `error.details.error_code`. The Disable API Key endpoint has two specific codes, `api_key_requester_unconfirmed` and `sandbox_egress_restricted`. Both arrive with status 403, so the HTTP status alone cannot distinguish them. The general HTTP errors that any Claude API method can return are possible here as well.

**If the code is `api_key_requester_unconfirmed`.** The API was unable to confirm that the request came from your organization, and it refused a change to an API key for that reason. What state things are left in depends on the operation you attempted:

- **Updating an API key:** the key did not change.
- **Archiving a service account:** the service account is archived, but some of its API keys are not.
- **Removing a user:** the person remains a member. They may be signed out, however, and some of their API keys may be turned off.

The second and third cases can leave the work partly done, so the error should not be read as proof that nothing happened.

**Fix.** Send the same request again; repeating it after `api_key_requester_unconfirmed` is safe. Should the error persist, contact Anthropic support and give them the `request_id` from the failing response.